**Handing a job to Claude Cowork makes me nervous. What stops it from firing off an email I never saw? Can I even stop it once it's going?**

You stay in control of work that you delegate in Claude Cowork, in three ways. Claude's actions show up in the sidebar, so you can see what it is doing. You can interrupt and redirect it at any point during the task. And Claude asks for your approval before anything consequential, such as sending an email, posting a message or changing a file outside your working folder. In your example, Cowork would ask you to approve before the email is sent.